CrowdStrike, Microsoft Security, Palo Alto Networks, SentinelOne, TrendAI and Wiz are the technology partners that Anthropic named when it announced the Claude Security public beta. Anthropic said these companies were embedding Claude Opus 4.7 into their tools, integrating the model's capabilities into the security platforms that enterprises already run.